**Q: What does Claude do in Dojo Tutor?**

In ClassDojo's Dojo Tutor product, Claude has two jobs according to Anthropic's ClassDojo case study. For tutors, it helps with preparation by analyzing previous sessions and creating custom lesson plans. For families, it generates highlight reels from tutoring sessions so they can see how their children are progressing. One parent quoted in the case study valued the video highlights because their child often hesitates to answer the tutor when the parent is present, and the feature gave them insight into sessions without having to be there.